The `zoom-general` skill in the partner-built Zoom plugin of anthropics/knowledge-work-plugins indexes four guides for Zoom Contact Center and Zoom Virtual Agent. "Contact Center Integration" connects Contact Center signals into external systems. "Contact Center App Lifecycle and Context Switching" implements event-driven engagement state and safe context switching. "Virtual Agent Campaign Web and Mobile Wrapper" deploys campaign-based Virtual Agent chat across a website and Android/iOS WebView wrappers. "Virtual Agent Knowledge Base Sync Pipeline" automates knowledge-base ingestion with a web sync strategy or a custom API connector.